An archivist at a local history society runs a transcription cell on an oral-history recording. No transcript appears, only the line "Failed to download audio file", and he suspects the speech-to-text service is down.

That message comes from an earlier step in the Claude Cookbook's Deepgram notebook (Python, published April 10, 2024). The notebook downloads the audio itself, then hands the bytes to Deepgram for transcription:

```python
response = requests.get(AUDIO_FILE_URL, timeout=60)
if response.status_code == 200:
    buffer_data = response.content
else:
    print("Failed to download audio file")
    return

payload: FileSource = {
    "buffer": buffer_data,
}
```

This code sits inside the notebook's `main()` function. Any status code other than 200 prints the message and returns before the transcription call is made, so he should check the link in `AUDIO_FILE_URL`. When the download succeeds, the audio travels to Deepgram in the `"buffer"` field of a `FileSource` payload.